A linked cloud account is the result of identifying an AWS account, a Google Cloud project, or an Azure subscription to an Anthropic organization and verifying it. The work is split between two places. You handle your part in the Verification Portal at https://portal.anthropic.com, and an admin of the cloud account runs a short setup in the cloud that grants verification access. Once the link exists, you can't remove it on your own.